**`invalid_grant` causes that require linking again**

`invalid_grant` on a Linked billing refresh (Claude Platform OAuth, a Beta Service) calls for linking the customer again in these cases:

- The refresh token expired.
- The refresh token was already used.
- The connection, the record that ties the customer's Claude organization to your user profile, ended.
- The connection's workspace was archived.

The response from `auth.claude.com` doesn't identify the cause. First rule out a suspended customer organization and an app-side problem affecting all customers together.